How much can retrieved examples help a Claude classifier? One demonstrated result is a gain of 22 percentage points, with accuracy moving from 71 percent to 93 percent. The improvement came from searching a dataset of examples by similarity in a vector database and supplying the most relevant matches for each query. Developers who want to apply the method to support tickets can find it outlined in Anthropic's classification recipe at https://platform.claude.com/cookbook/capabilities-classification-guide.